**How inputs reach a custom tool and how its result comes back**

Inputs arrive at a custom tool together in a single dictionary, and the result leaves as a dictionary too. A text result is wrapped as `{"content": [{"type": "text", "text": "result here"}]}`, with `type` set to `"text"` and the output under `text`. In the Claude Agent SDK for Python, this dict-in, dict-out pattern gives the function marked with `@tool` its signature, `async def my_tool(args: dict) -> dict`.

```python
from claude_agent_sdk import tool

@tool("tool_name", "When to use this tool...", {"arg_name": str})
async def my_tool(args: dict) -> dict:
    value = args.get("arg_name", "")
    return {"content": [{"type": "text", "text": value}]}
```